**Quick one: I'd rather send JSON to the Claude Platform OAuth token endpoint than form data. Allowed? And while testing, can I just stick the credentials on the URL?**

JSON is allowed. The pushed authorization request (PAR), token and revocation endpoints of Claude Platform OAuth (beta) accept either a JSON body or a form-encoded one (`application/x-www-form-urlencoded`). Set `Content-Type` to match the format you chose.

Credentials on the URL won't work, because `auth.claude.com` rejects credentials that arrive in a query string. Leave out the HTTP Basic `Authorization` header as well: the server doesn't read credentials from it, and the PAR endpoint can refuse a request that carries one. Client credentials belong in the request body.